Thirteen specialized skills cover a range of computer vision work: dataset management, model inference, evaluation of predictions, duplicate detection, embedding visualization and the development of custom plugins. Users reach these capabilities with plain natural-language requests. The skills connect to the FiftyOne MCP Server, and together they make up the FiftyOne plugin in the Claude plugin marketplace, built around Voxel51's open-source FiftyOne platform.